"Circle" is the name of the connection bundled with Circle Skills, a plugin for stablecoin app development in the Claude marketplace on claude.com. The connection links to api.circle.com. It appears first under the "What's included" heading of the plugin's listing, ahead of the individual skills such as accept-agent-payments and bridge-stablecoin.